An intern on a logistics software team has just added a shipping plugin to Claude and is unsure what comes next. She asks her mentor whether there is special syntax to learn before it does anything.

For the Voila API plugin from the Claude plugin marketplace, there are two ways in, and both depend on the plugin being installed first. The first is ordinary language: she can ask Claude about any Voila API operation, for instance "List available courier services and pricing for my parcel". The second is a command that invokes the plugin's skill directly:

```
/voila-api
```

The command is optional, since the plugin's listing presents it as something users can also do. Her mentor suggests starting with a plain question and typing `/voila-api` whenever she wants to call the skill by name.